**Format rules for `mcp_server_url` with type `wag`**

On a `wag` credential, which enables the workload authorization grants beta in Claude Managed Agents, `mcp_server_url` accepts up to 2,047 characters. The URL has to use the default port and a public ASCII hostname without a trailing dot, and it cannot include a username or password. Pointing it at an MCP tunnel is not allowed. SDK spellings are `mcpServerUrl` (Java), `mcpServerURL` (PHP), `McpServerUrl` (C#) and `MCPServerURL` (Go).